**Q: New to this. I built a small app on `claude-haiku-4-5` and want to try Claude Sonnet 5.6. What changes in behavior and cost?**

On cost, two things move upward. Claude Sonnet 5.6 (`claude-sonnet-5-6`) has a higher price per token than Claude Haiku 4.5, and the same text produces about 30 percent more tokens.

On behavior, the biggest difference is that Claude Sonnet 5.6 always has thinking on. Thinking is the reasoning the model does before answering, and it stays on even when your request doesn't ask for it.

Check your Messages API calls for four things that return errors on Claude Sonnet 5.6: thinking budgets, sampling parameters (`temperature`, `top_p`, `top_k`), prefill (ending `messages` with a prefilled assistant turn), and forced tool use (a tool choice of `any` or `tool`).